Priya runs a small events team, and every Monday she scrolls through a week of updates to prepare for the standup. The updates live in a custom artifact, an interactive page that Claude built for her and that saves what her teammates enter.

She doesn't have to read them line by line. Once a custom artifact in Claude saves entries, she can ask about those entries in the conversation. Before the meeting she types "Summarize what the team added this week."

Claude can also change the saved entries on request. On the first day of a new month, Priya asks "Clear last month's entries" instead of deleting rows one at a time. Both requests depend on the artifact saving entries in the first place, which needs a paid Claude plan.